A homework-help app in Ruby wants Claude to hand arithmetic over to the app's own code. The developer needs a way to describe the expected inputs, including a fixed set of operators, without maintaining a separate description by hand.

The Anthropic Ruby SDK defines tools, functions that Claude can have run, as classes. The input schema subclasses `Anthropic::BaseModel`. The tool subclasses `Anthropic::BaseTool`, names its schema with `input_schema`, and implements `call`:

```ruby
class CalculatorInput < Anthropic::BaseModel
  required :lhs, Float
  required :rhs, Float
  required :operator, Anthropic::InputSchema::EnumOf[:+, :-, :*, :/]
end

class Calculator < Anthropic::BaseTool
  input_schema CalculatorInput

  def call(expr)
    case expr.operator
    when :+ then expr.lhs + expr.rhs
    when :- then expr.lhs - expr.rhs
    when :* then expr.lhs * expr.rhs
    when :/ then expr.lhs / expr.rhs
    else raise ArgumentError, "Unsupported operator: #{expr.operator}"
    end
  end
end
```

`required` declares each field and its type, and `EnumOf` lists the four operator symbols. Inside `call`, fields are read as methods, such as `expr.lhs`.